**Making some tool arguments mandatory and others optional for Claude**

An event cannot do without a title, a start time and an end time, while guests and a repeat rule apply to some events only. The `create_calendar_event` example on the Claude API expresses this split by naming `title`, `start` and `end` in a list, written `"required": ["title", "start", "end"]`. The two properties missing from that list, `attendees` and `recurrence`, are optional. Both the list and the property definitions live in the JSON Schema object that describes a tool's arguments to Claude, the tool's `input_schema`.